**I pressed `x` on a subagent in `/tasks` by mistake, and now Claude says the agent was cancelled. How do I get it back?**

Claude Code doesn't auto-resume a subagent that you stopped yourself, whether with `x` in `/tasks` or with an SDK `stop_task` request. If Claude messages it, the message is refused and Claude is told the agent was cancelled, which is what you saw.

You can resume it yourself. While the subagent's row is still in the subagent panel below the prompt input, type into its transcript. That resumes the subagent, and from then on a message from Claude can auto-resume it again.